`client.receive_response()` on a `ClaudeSDKClient` gives Python applications built with the Claude Agent SDK a way to trigger initialization logic. The Python SDK can't register `SessionStart` as a callback hook, so treat the first message that `receive_response()` delivers as the signal to run your setup code. Here `initialize()` stands for your own function:

```python
async with ClaudeSDKClient(options=options) as client:
    await client.query("Analyze this codebase")
    started = False
    async for message in client.receive_response():
        if not started:
            started = True
            initialize()
        print(message)
```